Crunched is an AI Excel analyst built on Claude, Anthropic's AI model. It serves Excel power users at management consulting, investment banking, private equity and investment firms. Anthropic's customer case study describes it as purpose-built for the top 1% of Excel power users, a group for whom spreadsheet models are either the main deliverable or the backbone of every presentation. The case study contrasts this focus with generalist AI tools that are increasingly adding spreadsheet capabilities.